**Two "call the advisor more" prompts: are they installed the same way?**

*I maintain one Haiku 4.5 agent and one Opus agent. Paste both snippets at the end of my prompts and done?*

They go in differently. Both are Anthropic's system prompt blocks for the Claude API's advisor tool (beta), where an executor model consults a stronger advisor model.

The Haiku coding block is a swap. Remove the standard suggested timing and advice blocks and use it in their place, and only when the Claude Haiku 4.5 executor runs predominantly coding or write-task workloads. It opens:

```text
Consult a stronger reviewer who sees your full conversation transcript.
```

The Opus checkpoint block is an addition to the system prompt, reserved for an Opus executor that you have observed under-calling. It opens:

```text
Call advisor for design, architecture, and risk questions where you won't touch a file.
```